**Q: Any concrete time savings from Claude Code at Smartsheet? Specific tasks, please.**

Anthropic's Smartsheet case study gives two. Code documentation that previously took two weeks came down to four hours with Claude Code. Separately, the engineering team built an AWS cost management analysis tool in 30 minutes.

Note the difference in status between the numbers attached to that second example. The 30 minutes is the reported build time, while the financial benefit is a forecast: the tool was projected to save hundreds of thousands of dollars annually, and the case study does not report that amount as already saved.